**In my experience more data points never hurt. After the Claude model and effort comparison settles on a winner, why not sample extra combinations for context?**

An eval-driven cost-reduction search rules out that kind of probing "to be sure". The model×effort walk, which tests cells (pairings of a Claude model and an effort level), stops itself once no unprobed cell projects under the incumbent's cost and the extension trigger, the condition for extending the walk, is quiet. The incumbent, your current best cell, is then the answer. Wanting context is legitimate, and the search has a sanctioned route for it: the declared quality-reference cell, a cell designated as the reference point for quality. Use that one to buy information outside the walk instead of sampling further cells.